**Long output in one request**

Producing a long response from Claude Opus 5.5, Claude Sonnet 5.5, Claude Fable 5.1 or Claude Haiku 5.5 usually takes just one Claude API call, without stitching replies together through continuation. The reason is the output ceiling: these current models allow as many as 128K output tokens, far above the 4096 set in the Claude Cookbook's continuation example for the legacy Claude Haiku 4.5. The setting to raise for a longer reply is the request's `max_tokens` parameter.